At a translation agency, the app developer has a Claude Console login but no `kubectl` access. A colleague deployed the link to the glossary MCP server yesterday, and the developer needs its hostname for a Messages API request.

The Console shows it. MCP tunnels, in research preview on Claude Platform, each have a detail page that displays the tunnel domain. He opens the MCP tunnels page at `platform.claude.com/workspaces/default/resources/mcp-tunnels`, uses the workspace picker in the sidebar to select the workspace that holds the tunnel, and opens the tunnel's detail page from there.

Selecting the workspace matters when the agency has several. A tunnel created by the Helm chart's setup component sits in the organization's default workspace unless `api.wif.workspaceId` was set, so he asks his colleague which one applies. With the domain, he addresses the server as `https://<route>.<your-tunnel-domain>/<path>`.